Three teachers are drafting a shared curriculum plan. One of them, Aiko, has been working with Claude in a chat on her own and forwarding screenshots to the other two, who then send corrections that she types back in. Every change passes through her.

Claude Tag removes that relay. It adds Claude to the team's Slack workspace as a member, and when someone tags Claude in a channel it has been added to, all the people in that channel can watch the exchange and join it. A solo chat with Claude involves only one person. Aiko adds Claude to the planning channel with `/invite @Claude` and tags it with the draft request. Her colleagues read Claude's reply in the thread and post their corrections there directly, and Claude reads those replies without being tagged again.